# From the Support Inbox: Four Replies About Agent Skills

Agent Skills are folders of instructions, scripts, and resources that Claude uses through the code execution tool in the Messages API. These replies answer messages from developers evaluating them.

**"Our cloud spend goes through AWS. Do we need separate Claude API credentials?"**
Credentials for a cloud platform that offers Skills are accepted as an alternative to Claude API credentials. Claude Platform on AWS offers the feature with stable status, as do the Claude API and Claude Models on Google Cloud (Anthropic managed). Microsoft Foundry is also stable, but only for Hosted on Anthropic deployments, and it does not support the skill version download endpoint.

**"We standardized on `claude-fable-5-1`. Is it covered?"**
Yes. Among Fable models, Skills support `claude-fable-5-2`, `claude-fable-5-1`, and `claude-fable-5`. The supported Mythos models are `claude-mythos-5-2`, `claude-mythos-5-1`, `claude-mythos-5`, and `claude-mythos-preview`.

**"If I upload a Skill, does it join the set that everyone can use?"**
No. An uploaded Skill is a custom Skill, and it is private to your workspace. You manage it yourself through the Skills API. The Skills open to every user are the pre-built ones, which Anthropic creates and maintains.

**"Does private mean that nothing is retained?"**
Those are separate matters. Workspace privacy describes who can use a custom Skill. Retention follows its own rule: Agent Skills do not qualify for zero data retention (ZDR), and Skill data falls under the standard retention policy.